**Google Cloud permissions for creating a key for Claude**

Preparing a Google Cloud KMS key for Anthropic's customer-managed encryption keys (CMEK) feature means making or choosing a key ring, making the key, and granting Anthropic's service account access to it. Two things have to be in place in Google Cloud first. One is an enabled Cloud KMS API. The other is the right to create key rings and keys and to set their IAM policy, which comes from `roles/cloudkms.admin` or equivalent permissions.